**Reaching a lab server when Add compute can't be selected**

Postdoc Arjun wants Claude to process telescope data on a server he normally logs in to from a terminal. In his chat, the option for attaching a machine can't be selected. His institute uses customer-managed encryption keys (CMEK), has **Chat and Cowork unified** on, and isn't a HIPAA organization.

Under those conditions, Claude Science members who can't select **Add compute** have another way in, through the Claude desktop app:

1. In the **Code** tab, add an SSH connection to the server and start a session on it.
2. Open a new chat and ask Claude to use that machine over SSH.

Arjun has to send those messages from the desktop app on his computer, because in CMEK organizations code doesn't run on these machines from the web or a phone. Shell commands over SSH run with no sandbox.